**Claude Tag can currently reach an upload server I don't want it using. How do I shut that off, and must I list every port and HTTP method?**

No listing is needed. A block entry, which is a domain entry with the `block` action, matches all ports, methods, and paths by default. Add one to the Claude Tag Bundle to refuse requests to a host Claude could otherwise reach. In Python:

```python
import anthropic

client = anthropic.Anthropic()

domain = client.beta.organization.claude_tag.bundles.domains.create(
    "capp_011CZkZjLP1cWxj5EtMmdgbq",
    match={"hosts": ["uploads.example.com"]},
    action={"type": "block"},
)

print(domain.id)
```

The first argument is the Bundle's `capp_` ID. This uses the beta Claude Tag API, available to Claude Enterprise organizations only. Be aware that block entries don't cover every route to a host, such as Claude's fetch tool.